**Decision guide: stay in Claude Cowork, revise, or hand off**

Knowing when to stop and hand off is one of three habits that Anthropic's Claude Cowork Product Guide finds in the people who benefit most from Claude Cowork. The other two are front-loading context and being specific about what they want. The guide notes that no secret feature is involved. The questions below apply the guide's advice on where a piece of work belongs.

**Does the task involve files and context spread across tools?** Keep it in Claude Cowork. File-and-context work across tools is what the guide says Claude Cowork is best for.

**Is the task production code across a repo?** Hand it to Claude Code. When Claude Cowork detects a coding task, it will itself offer to launch a Claude Code session.

**Is it a quick factual question, or a matter of thinking something through in conversation?** Claude.ai is the lighter-weight option for those.

**Has Claude Cowork already produced a draft that is mostly right?** Continue in the same conversation. If the first draft is 80% right, the guide recommends telling Claude Cowork what to change instead of starting over. Its reasoning is that Claude Cowork remembers the conversation, and it edits faster than it regenerates from scratch.